**Q: I think I followed all the setup steps for the Claude Academy MCP chatbot, but I'd love a quick sanity check before going further. How can I tell it's working?**

Run `main.py` from the project directory and look for a chat prompt. For the CLI chatbot in the Claude Academy course "Claude with Google Cloud's Vertex AI", the command is `uv run main.py` with UV (recommended) or `python main.py` with standard Python. Once the prompt appears, type a simple question such as "what's 1+1?" to verify that everything is working correctly. A plain question is a suitable test because the starter project, `cli_project.zip`, already includes basic chat functionality with Claude.